# Lecture notes: why one API call does not save the cat picture

Consider the smallest computer use request in the Anthropic Python SDK:

```python
import anthropic

client = anthropic.Anthropic()

response = client.messages.create(
    model="claude-opus-5-6",
    max_tokens=1024,
    tools=[{"type": "computer_toolset_20260801"}],
    messages=[{"role": "user", "content": "Save a picture of a cat to my desktop."}],
)
```

When this call returns, no mouse has moved, because the application runs every desktop action itself. The call is only the first of four steps.

1. The application provides the toolset and a prompt.
2. Claude judges whether acting on the desktop helps and, if so, answers with calls to member tools, the toolset's individual actions such as `screenshot` or `left_click`.
3. The application runs the calls in order and sends back results.
4. Claude studies the results and either asks for more actions or finishes.

Steps 3 and 4 repeat with no further user input, and that repetition is named the agent loop.

**How the loop knows where it is.** A `stop_reason` of `tool_use` sends the application back to step 3, with calls to run and answer. A text response addressed to the user signals that Claude has judged the work complete.

**What step 3 sends back.** The content of a `tool_result` depends on the member that was called. `screenshot` and `zoom` are the only two that need an image. `cursor_position` reports its coordinates as text. For the rest, including `left_click` and `type`, a brief acknowledgment such as `[{"type": "text", "text": "OK"}]` is enough.

The Python and TypeScript SDKs also offer a computer toolset class for `computer_toolset_20260801`, in beta. The steps above describe the work of an application that handles the calls itself.